**Q: We have two products on Claude Fable 5.2: a coding assistant people chat with live, and an agent that runs unattended for a long time. `medium` or `high` effort for each?**

For the live assistant, `medium` is the natural fit. On Claude Fable 5.2 that level suits interactive coding, chat, and everyday knowledge work.

The unattended agent belongs at `high`, which suits hard coding, research, agentic work, and long unattended runs. The tradeoff is time: turns at `high` take noticeably longer to finish than turns at `medium`. A person waiting on each reply will feel that delay more than a background job will. Check both choices against your own evals, especially if the live assistant sometimes handles hard coding problems.